So that AI coding agents can give complete, detailed guidance, they can fetch the whole text of any page in Apollo's documentation, delivered as Markdown. Fetching that full content is the job of Docs Read, which has the tool name ApolloDocsRead. It is one of three tools in Apollo GraphOS Tools, alongside ApolloDocsSearch and ApolloConnectorsSpec.